**Silent gaps in an activity-based export**

A session going from `active` to `archived`, or being deleted, goes unnoticed by a poll for new activity on Claude Enterprise remote sessions in the Claude Compliance API. In rare cases new activity slips by as well, with no error, when its time was saved late or not at all. Fetching the transcript works independently of that timestamp. Schedule occasional full listings in the default order, because the poll sees only what advances `updated_at`.